Orchestration mode carries a cost warning. The mode is a session switch, built on the Claude API, that makes parallel subagents the default way to handle substantive tasks, and that fan-out multiplies token usage. One request from the user can spawn many separate subagent conversations, each of which consumes tokens. A developer should therefore reserve the mode for work that justifies the expense and leave it off otherwise.